# Briefing: Preparing a Quarterly Business Review with `/performance-report`

**What it is.** The Quarterly Business Review (QBR) is one of three cadence templates in the performance-report skill of Anthropic's marketing plugin (GitHub repository anthropics/knowledge-work-plugins). It is the strategic review for leadership. The other two are a weekly quick-scan report for team standups and a monthly report that serves as the standard stakeholder report.

**What it contains, in order.**
1. Quarter performance vs. goals
2. Year-to-date trajectory
3. Channel ROI analysis
4. Campaign performance summary
5. Competitive and market observations
6. Strategic recommendations for next quarter
7. Budget request and allocation plan
8. Key experiments and learnings

**Forecasting options.** A QBR author who wants projections can draw on five simple approaches in the same skill. Scenario modeling produces best case, expected case and worst case projections. Funnel math derives outputs from inputs, such as customers from leads and a conversion rate. A year-over-year comparison uses last year's pattern as the baseline and adjusts it for growth rate. A moving average smooths noise across the last 3-6 periods. Linear projection carries the current trend line forward and is useful for stable metrics.

**Warnings to carry into the review.** The skill says to present forecasts always as ranges and never as exact numbers. Any forecast resting on fewer than 12 data points should be marked low confidence. Projections 1-3 months out are more reliable than long-term ones. External factors, namely market shifts, competitive moves and economic changes, can invalidate a forecast built on trends.